Two editors at a publishing group compare notes. Both have confirmed that the Claude app autocompletes in Slack, invited Claude with `/invite @Claude`, and mentioned it again to see whether it is turned on. Both still get no reaction and no reply. For Sam, one channel is affected. For Ingrid, every channel in her workspace is silent.

With Claude Tag, the product that answers `@Claude` in Slack, the scope of the silence decides who to contact after those three checks. Sam's single-channel problem goes to the Claude admin, who manages the organization's Claude account at claude.ai.

Ingrid's problem goes to whoever administers Slack for her. Silence across a whole workspace or a whole Enterprise Grid usually needs a Slack admin to fix. In both cases, the material to send along is the set of admin troubleshooting entries for a silent workspace.